**What is Greptile? I keep seeing the name in Claude Code plugin lists.**

Greptile is an AI-powered code review agent that integrates with GitHub and GitLab, the two code hosting platforms named in its description. It produces automated review comments on pull requests. The reason it shows up in Claude Code plugin lists is that Greptile has a listing on the claude.com plugin marketplace, where it is offered as a plugin for use from Claude Code. Once the plugin is set up, a developer can work with Greptile's reviews from inside a Claude Code session.